Staff at a regional tax practice spend a large part of their week writing by hand, then answering questions about what they wrote. The managing partner asks an associate to find out whether a bigger firm has reduced both burdens and how it set things up.

The associate finds an answer in Anthropic's article "Building AI agents for startups," dated November 3, 2025. It describes Armanino as one of the largest accounting firms in the US and says the firm deployed Claude in Amazon Bedrock. Anthropic reported two results: time spent on manual writing tasks fell by 65%, and follow-up clarifications were cut by 60%. Both numbers speak to the partner's question, since one concerns the writing and the other the back-and-forth afterward. Anthropic lists Armanino among its examples of removing repetitive work so people can focus on what moves the business forward.